**Questions and answers: StubHub's tools and ticket data in Claude**

*What is StubHub in Claude for?*
It lets users explore live events directly from Claude. StubHub's entry on the Claude marketplace (claude.com/marketplace/plugins/stubhub) describes it that way and offers an "Add to Claude" button for adding it.

*How many tools does the StubHub listing provide?*
It provides three, named `event_search`, `fetch_listings` and `highlight_listing`. They are shown together under the heading "Tools."

*What ticket details can a user see?*
According to the marketplace entry, a user can access live ticket availability, pricing and view quality. Availability, price and view are the three details it names.

*Is that information current?*
StubHub's entry says so in two ways: it calls the availability "live," and it says that availability, pricing and view quality are accessed "in real time."

*Does the assistant keep track of what a user likes?*
The entry says it does. Its full sentence is: "Access live ticket availability, pricing, and view quality in real time with an assistant that remembers your preferences."

*Which tool name is plural?*
Only `fetch_listings` ends in a plural. The similar-looking `highlight_listing` is singular, and `event_search` is the one tool whose name refers to events instead of listings.